**Q: What happens when nested subagents in Claude Code hit the maximum depth? Does the task crash?**

An ordinary subagent keeps going. At the nesting depth limit (three layers below the main conversation by default), Claude Code withholds the `Agent` tool, which is the tool used to spawn subagents. A subagent at that layer can't delegate with it, so it performs the assigned work itself and returns one summary.

Forks are the exception. A fork is the kind of subagent that doesn't start from a fresh context, and it inherits its tool list. At the limit a fork still has `Agent` in that list, but calling the tool returns an error and no subagent is spawned.